**Annotated terminal session: an organization admin prepares to run Terraform**

This session readies a laptop for a configuration that uses the Anthropic Terraform provider (beta) on the Claude API to manage organization resources alongside Managed Agents resources in an existing workspace.

```bash
ant profile list
ant auth login --profile admin --scope org:admin --base-url https://api.anthropic.com
ant profile set base_url https://api.anthropic.com --profile admin
ant profile activate default
env -u ANTHROPIC_BASE_URL terraform plan
```

Line 1 shows which profile is active, marked `*`; here it is `default`. That has to be noted first, because line 2 makes `admin` the active profile. Line 2 yields the organization-level credential and succeeds only for an organization admin.

Line 3 matters when a profile called `admin` already existed, since an existing profile keeps the base URL of its first login.

Line 4 returns to the workspace login that Managed Agents resources need. If line 1 marked nothing, or marked `admin`, activate another workspace login instead. With none available, `ant auth login --profile default` creates one.

Line 5 applies when `ANTHROPIC_BASE_URL` names a proxy or gateway. Every Terraform command then starts with `env -u ANTHROPIC_BASE_URL`, because otherwise the provider can send the admin token there.

The configuration uses both logins:

```hcl
variable "organization_id" {
  type = string
}

provider "anthropic" {
  organization_id = var.organization_id
}

provider "anthropic" {
  alias           = "admin"
  organization_id = var.organization_id
  profile         = "admin"
}
```

Each organization resource and data source sets `provider = anthropic.admin`. The block with no alias follows the active profile, which is why line 4 must come before the plan.